Every run of an incident-triage agent on the Claude API opens with requests for the alert details and the service's recent deploys. Since those calls are known in advance, the application can execute them itself and supply the results in the opening user turn. Later calls then have extra input tokens to carry, and thinking may come before the first output, so the team times typical runs, the slowest runs and, for an engineer watching the screen, the first visible output. This technique is prefetching.